**Claude Code `--resume` with a transcript file**

The `--resume` flag in Claude Code accepts more than a session ID. In its place you can pass the path to a session's transcript file, which has the `.jsonl` extension. The path must be absolute. Claude Code then continues the conversation stored in that file, so a non-interactive `claude -p` call can name its conversation either by ID or by transcript path.